**Q: I'm new to voice dictation in the Claude Code VS Code extension. It sometimes stops listening on its own and I panic that I lost everything I said. Why does it stop?**

Voice dictation stops by itself in two cases: after 15 seconds without recognized speech, or on reaching the 2-minute limit. Your words aren't lost when that happens, because the text so far is kept.

Claude Code 2.1.307 made this visible. It added a notice on the microphone button in the VS Code extension that appears when dictation stops by itself. The notice says why it stopped and tells you that the text dictated so far is kept. Look at the microphone button next time to see which of the two reasons applied.